**Questions and answers: MCP servers, Claude Code, and the Compliance API**

*Which product gives access to Claude Code session content?*
The Claude Compliance API provides it for Claude Enterprise, covering Claude Code through the CLI and Claude Desktop. Claude Platform customers can use the API too, but they receive activity feed events without prompts or model responses.

*Is there an integration that covers MCP servers?*
Two examples do. Check Point's Workforce AI Security gives enterprises audit-grade visibility into Claude usage across surfaces and organization-level MCP servers. It breaks usage analytics down by user and by surface, and it examines the content of chats and uploaded files to flag PII, credentials, and regulated data. Bloom Security approaches the subject as an endpoint security platform, with visibility and governance over each AI tool, plugin, and MCP server in the organization. Through the Compliance API, Bloom reaches every session, file, and configuration change across all users.

*How can a security team learn which developer did what in Claude Code?*
Endor Labs AI Governance attributes Claude Code activity to real developer identities. It does so by pulling users, roles, and groups from Claude Enterprise, which lets teams apply role- and group-aware guardrails across their AI coding agents.

*What shows how much Claude Code usage is still unprotected?*
Clover Security reports, for the whole organization, who is building with Claude Code, how much Clover already protects, and where gaps remain. After that it extends its security controls to every developer.